**Q: I assume the clinical-trial-protocol skill just names the disease in the inclusion criteria and leaves the details of confirming it to me. Correct?**

No, it asks for more than a disease name. In Anthropic's clinical-trial-protocol skill (anthropics/healthcare on GitHub), the Step 2 instructions have Claude write 2-3 diagnostic/disease criteria among the inclusion criteria. The confirmed-diagnosis item must specify how the diagnosis is established, whether by histological, imaging or clinical criteria, and must name the staging system. The criteria also state the disease stage or severity required to enroll, including measurable disease if that applies to the trial. Duration of disease is included only if it is relevant. The result is still a preliminary draft, and the skill's README says professional consultation is required.